**Theme-by-theme summaries for 5-15 search results**

Between 5 and 15 results, an enterprise search answer is meant to be organized by theme. Claude opens with an overall answer, summarizes each thematic group of related results, names the top 3-5 most relevant sources as key sources, and reports how many items were found and across which sources. Anthropic specifies this medium-result-set format in the knowledge-synthesis skill of its enterprise-search plugin, published in the knowledge-work-plugins GitHub repository.